**I'm new to connecting monitoring tools to Claude. My teammate says the Coralogix plugin lets you just ask questions in plain language about logs, metrics and traces. Is that really what it's for?**

Your teammate has it right. According to its listing in the Claude marketplace, the Coralogix plugin enables Claude to work with a team's logs, metrics and traces so that users can explore and debug issues through natural language. The listing names three kinds of work: running queries, inspecting incidents and alert details, and grounding answers in the data that the team already relies on. That last point means Claude's replies can draw on your own Coralogix telemetry. The listing sums up the aim as "Bring Coralogix into your AI workflow."